**I'm new to healthcare IT and was asked to make our Claude Desktop rollout HIPAA-compliant. We run it through our own cloud account on Amazon Bedrock. What do I need in place?**

Your setup is called Claude Desktop on third-party (3P), and two things need attention on both Amazon Bedrock and Google Cloud's Agent Platform. First, have a BAA in place with your cloud service provider. Second, review every MCP server for HIPAA compliance before you connect it to the app, since configured remote MCP servers can receive user data, prompts, and completions along with the cloud provider.

Should you move to Google Cloud's Agent Platform, also check data sharing. Turning it on for a Claude model gives Anthropic access to prompts to that model and to its responses.